**Q: I've always assumed trust.anthropic.com is the only place Anthropic puts trust and safety material relevant to Claude Code. Is that right, or am I missing something?**

You're missing one site. Anthropic also has a Transparency Hub, located at https://www.anthropic.com/transparency. For Claude Code users who want more on trust and safety, Anthropic names two resources side by side: the Transparency Hub and the Anthropic Trust Center, which is the site you already know at https://trust.anthropic.com.

The two addresses are built differently, which matters when you type them from memory. The Trust Center has its own subdomain, trust.anthropic.com, while the Transparency Hub is the /transparency path on www.anthropic.com.